"Who needs an organization here, us or our members?" asks the maintainer of a family-history website. The members are mostly individuals tracing their ancestors, and she wants them to log in with their Claude accounts.

For signing in with Claude, a beta feature, the answer depends on the side. As the developer, she needs a Claude Console organization on the first-party Claude API (`api.anthropic.com`). Her members need no Claude organization, provided that the sign-in asks only for the account identifier, email address, and name. One exception applies: if the app is limited to the developer's organization, that exemption for users no longer holds. A public site like hers fits the simple case when it requests just those three details and isn't limited to her organization.